**First project on the Claude API, and the lineup has Fable, Opus, Sonnet and Haiku. How am I supposed to pick?**

Start with Claude Platform's "Choosing the right model" guide at https://platform.claude.com/docs/en/about-claude/models/choosing-a-model. It treats the decision as weighing three things: capabilities, speed and cost.

The published specifications show how speed and cost vary. Claude Opus 5.6 has moderate comparative latency and a base price of $4 input and $20 output per million tokens. Claude Sonnet 5.6 is rated fast at $2 and $10. Claude Haiku 5.5 is the fastest, starting from $0.10 and $0.50. Claude Fable 5.2 has moderate latency at $8 and $40. Actual latency depends on prompt length, output length and thinking effort. The guide helps you set those differences against the capability your task needs.